An application that references PDFs by `file_id`, the identifier of a file uploaded with the Files API, must change its approach on a platform limited to base64-encoded PDF sources. Amazon Bedrock is such a platform. It makes Claude's PDF support available on all models via both Managed Agents and the Messages API, with base64 as the sole source type.